**We added a second host to our Claude Enterprise MCP tunnel. For the post-leak CA list, does it have its own fingerprint?**

No, an added host uses its first host's certificate authority (CA). The unit to work through is the install: the engineer prints the CA fingerprint of each install of the tunnel, and that includes stopped installs and any that share a cluster or host. On Helm, use each install's own name and cluster context; on Docker Compose, use its own deployment directory. Added hosts do matter in the following step, where you add any other CA that a proxy, including one on an added host, might still serve.